A worker prints every command result to a log collector, and months later those results are still stored there. No Anthropic control removes or masks them, since enforcing retention after tool output lands on customer infrastructure is beyond Anthropic's reach. The operator decides how long such logs live and what gets redacted from them. This division holds for any Claude Managed Agents environment created with `config.type: "self_hosted"`, the type in which the agent's tools execute in a container you run.